**Tidio and Claude: a timeline**

Tidio is a customer service company whose local market is Poland. The sequence below follows Anthropic's customer story about Tidio and Lyro, its Claude-powered AI agent.

**2015.** Tidio is founded and starts as a live chat solution. It later evolves into a customer service platform focused on e-commerce. As the company scales, it observes that support teams spend enormous time answering the same questions.

**Evaluating AI models.** Tidio looks for a model to build on. CEO Tytus Gołas recalled: "ChatGPT wasn't a good solution for us. We needed something more sophisticated and developer-friendly that we could integrate into our system. Then we found Claude and fell in love." He credited Claude's quality, its design and the attention given to building a solution for SaaS (software-as-a-service) creators.

**Mid-2023.** Tidio becomes the second company worldwide to release a Claude-powered conversational AI product, according to Anthropic.

**Results reported in the story.** Adoption of Lyro grew by 700% in one year. More than 2 million customer conversations were resolved through AI automation. Tidio also automated 71% of its own customer support across live chat and email.

**Plans at the time of the story.** Tidio was aiming for 80% automation rates and wanted to expand into a multi-channel help desk. It was developing self-learning loops, in which Claude analyzes past interactions, extracts questions and answers that look repeatable, and feeds that knowledge back into Tidio's knowledge base. CTO Marcin Gwizdała summed up the stage this way: "The revolution happened. Now comes evolution."